The Claude Code Managed Settings API is a beta part of the Claude API, and only Claude Enterprise organizations can use it. Every request to it, including a call that sets an RBAC Group's Claude Code managed settings, has to send this header:

```
anthropic-beta: ce-claude-code-managed-settings-2026-10-06
```

Leaving the header out produces a `404` response. A request from an organization that has not been enabled for this beta gets a `404` as well, even when the header is present.